# Questions about `sshHostAllowlist` in Claude Desktop on 3P

**What does the key do?** In the managed configuration of Claude Desktop on 3P (third-party), `sshHostAllowlist` ("SSH host allowlist") is an array of strings, supported since 1.40609.0, that turns on SSH sessions in Code for the hosts it names. The value `*` allows any host.

**Is SSH available when the key is unset?** It is off, except when the device's Claude Code managed settings list hosts.

**How is a host written?** An entry is a hostname or a wildcard. The wildcard `*.corp.example.com` covers `corp.example.com` as well. For a host with an alias in `~/.ssh/config`, the entry is the `HostName`, not the alias. Jump hosts need entries too.

**What may reach an allowed host?** The app may forward the session's inference credential, though no AWS sign-in or Google credentials file. With `otlpEndpoint`, your collector endpoint and headers are added.

**Does the list act as a firewall?** No, it does not limit network access.

**Whose rules apply on the host?** A host's own Claude Code managed settings replace the app's rules. The exception is when those settings set `parentSettingsBehavior` to `"merge"`.

**What happens to work in progress when an administrator tightens the configuration?** Taking a host out of `sshHostAllowlist` ends that host's sessions and terminals within minutes. The related key `disableDesktopLocalSessions`, which turns off Code sessions on the device, follows different timing. A running local session ends at its next message or later, with no way to resume it, and Code routines set to run on the device are held while that key is set.